The guard `when permission == "ask"` narrows a C# `switch` case to tool calls that are paused for approval in a Claude Managed Agents (beta) stream. `permission` is a nullable string read from each event's `EvaluatedPermission`. The guard goes on two cases: toolset calls (`BetaManagedAgentsAgentToolUseEvent`) and MCP calls (`BetaManagedAgentsAgentMcpToolUseEvent`). For both, a confirmation for `call.ID` is all that the client sends. `Approve` is your decision function, and `Confirm` is your helper that sends a `BetaManagedAgentsUserToolConfirmationEventParams`.

```csharp
string? permission = e.EvaluatedPermission?.Raw();
switch (e.Value)
{
    case BetaManagedAgentsAgentToolUseEvent call when permission == "ask":
        await Confirm(call.ID, Approve(call.Name, call.Input));
        break;
    case BetaManagedAgentsAgentMcpToolUseEvent call when permission == "ask":
        await Confirm(call.ID, Approve($"{call.McpServerName}/{call.Name}", call.Input));
        break;
}
```